**What lets a debate simulator reason in real time**

For an interactive debate simulator built by Claude to produce counterarguments and judge answers live, without the user leaving the tool, it needs access to Claude's reasoning. The user decides whether to grant that access. The choice comes as a request that appears the first time the artifact uses Claude, and allowing it is what enables those real-time capabilities.